**`GET /v1/organizations/connectors`**

`GET /v1/organizations/connectors` lists a Claude Enterprise organization's connectors, Anthropic-added ones included. Every entry tells you whether the connector is on, which tools it restricts and who added it. Appending `/{connector_id}`, a connector's `id`, retrieves a single one. The endpoint belongs to the Admin API's beta Connectors API (unavailable with HIPAA readiness enabled) and accepts a Compliance Access Key with `read:compliance_org_data` while the Compliance API is on.

```bash
curl --fail-with-body -sS \
  "https://api.anthropic.com/v1/organizations/connectors/$CONNECTOR_ID" \
  -H "x-api-key: $ANTHROPIC_COMPLIANCE_ACCESS_KEY" \
  -H "anthropic-version: 2026-10-21" \
  -H "anthropic-beta: ce-connectors-2026-09-16"
```